An auto shop owner once received an inbox summary from a new hire that listed every subject line, explained each sorting choice and marked everything "probably." It took as long to read as the mail did. The inbox-manager skill in Anthropic's Small Business plugin tells Claude to leave four things out of its digest, the owner's short email summary:

- Subject lines in bulk, since a list of subjects only restates the problem.
- Explanations of how the sorting worked, because the owner cares that it is right, not how.
- Itemized contents of the handled bucket, which gets a count and categories; the owner can ask for more.
- Confidence hedging on every item.

If Claude was unsure about one item, it says so on that item alone.